**Five pages for the teacher, two per worksheet**

Five pages is the ceiling for the teacher's document and two pages is the ceiling for each student worksheet when a science lesson is split into tiers. The five-page document takes the form of one integrated differentiated lesson plan arranged by phase, never three separate per-level plans, and it comes with three student-ready worksheets. Both limits appear in the science mapping of `k12-lesson-differentiation`, one of the agent skills included with Claude for Teachers, whose source code is in Anthropic's anthropics/k12-teacher-skills repository.